# A pairing session on MCP and the Anthropic TypeScript SDK

**Priya:** Our Model Context Protocol server starts as a local command. Can I list it in `mcp_servers`?

**Tomas:** That Claude API parameter has Claude connect directly to a remote server. It fits when the server has a URL and you want nothing from it but tools. Yours is local, so use the SDK's MCP helpers. They are also the choice when you need prompts, resources, or more control over the connection.

**Priya:** Do the helpers open the connection?

**Tomas:** No, you connect with `Client` from the `@modelcontextprotocol/sdk` package and give it a transport. After that, the client offers `getPrompt()`, `listTools()` and `readResource()` for fetching data.

**Priya:** So what do the helpers add?

**Tomas:** Type conversion, which saves boilerplate. The module `@anthropic-ai/sdk/helpers/beta/mcp` exports four functions that turn MCP types into Claude API types. `mcpTools` handles tools and `mcpMessages` handles prompt messages. A resource goes through `mcpResourceToContent` to become message content, or through `mcpResourceToFile` to become an upload.

**Priya:** I only need tools today.

**Tomas:** Then call `mcpTools()` with two things, the list from `listTools()` and the client itself. Its return value fills the `tools` field of the beta `toolRunner()` method, which routes the model's inputs to the right tool and sends results back.

```typescript
import Anthropic from "@anthropic-ai/sdk";
import { mcpTools } from "@anthropic-ai/sdk/helpers/beta/mcp";
import { Client } from "@modelcontextprotocol/sdk/client/index.js";
import { StdioClientTransport } from "@modelcontextprotocol/sdk/client/stdio.js";

const anthropic = new Anthropic();
const transport = new StdioClientTransport({ command: "mcp-server", args: [] });
const mcpClient = new Client({ name: "my-client", version: "1.0.0" });
await mcpClient.connect(transport);

const { tools } = await mcpClient.listTools();
const finalMessage = await anthropic.beta.messages.toolRunner({
  model: "claude-opus-5-6",
  max_tokens: 1024,
  messages: [{ role: "user", content: "Use the available tools" }],
  tools: mcpTools(tools, mcpClient)
});
```